**Decision guide: choosing a streaming call and helper in the Claude API Ruby SDK**

Streaming delivers a Claude response incrementally. In Ruby, two choices shape the code: which method opens the stream, and which helper reads it.

**Which method opens the stream?**

- For a request with no beta features, call `client.messages.stream`.
- For a request with beta features, call `client.beta.messages.stream(..., betas: [...])`. Its helpers match those of the non-beta method.
- Do not choose `client.messages.create(..., stream: true)`. The Ruby SDK raises `ArgumentError` for that call.

**Which helper reads it?** Below, `stream` is the object that either streaming method returns.

| What you need | What to use |
|---|---|
| Text shown as it arrives | `stream.text.each { ... }` |
| Raw events plus helper events, on a new stream created with `tools:` | `stream.each` |
| Final output token count | `stream.accumulated_message.usage.output_tokens` |

A chat-style terminal program that only displays words needs the text helper:

```ruby
stream.text.each { |text| print(text) }
```

An application that gives Claude tools and wants to see events as they come uses `stream.each` on a fresh stream, because that iterator delivers both the raw events and the helper events.

Any program that reports token counts takes them from the accumulated message, which is the message assembled from the whole stream:

```ruby
message = stream.accumulated_message
puts message.usage.output_tokens
```

Text display and usage reporting combine on one stream, provided that the `stream.text` loop comes first. After the stream is consumed, the text helper yields nothing.